**Measured effects of the focused-research prompt**

The focused-research prompt for Claude Opus 5.6 goes at the start of the system prompt:

```text
Keep each tool output small. Use narrow search terms and print only the few lines or the one section you need. Widen only if the first look misses. The reader sees only your final answer, not your research, so anything you found and left out is lost to them.
```

Anthropic's testing found that it reduced needless research and cut cost by 10–33 percent on document and research tasks. Scores on web research and workflow evaluations dropped slightly, so verify quality on your own tasks. Coding is not a recommended use.